# How to install a plugin in Claude Code 2.1.337

Claude Code is Anthropic's agentic coding tool for the terminal and IDE. Version 2.1.337 shortened the path from finding a plugin to using it.

**1. Install from a git address.** In a terminal session, enter the slash command that this release added:

```
/plugin install <git address>
```

The address can be typed or pasted, and three forms are accepted: a `git@` address, an `https://` address, or the short `owner/repo` form. The plugin can be used right away.

**2. Or install from outside the session.** A plugin can also arrive through `claude plugin install` run in another terminal, or through a SessionStart hook. As of 2.1.337, a session that is already open can load plugins installed either way without `/reload-plugins`.

**3. Supply options, if your organization permits the plugin.** Three commands were changed to refuse options for a plugin that your organization blocks:

- `claude plugin configure`
- `claude plugin install --config`
- `/plugin install`

**4. Expect fewer questions in VS Code.** The extension's plugin install now asks only for options that are required and have no default. No restart banner appears after you save them.

Two other changes to the VS Code extension shipped in the same version. Saving a proposed diff accepts the edit, with no need to click in the diff first. Links of the form `vscode://anthropic.claude-code/open` once more accept prompts longer than 5,000 characters.